A developer at an energy company has already built his own AI assistant for field technicians. The meter readings it needs are stored in ClickHouse Cloud, a fully managed analytical database, and he wonders whether only the assistant that comes with the database can reach them.

The Claude Marketplace listing for ClickHouse Cloud says access is wider than that. ClickHouse Cloud includes ClickHouse Agents, which is powered by Claude, but other AI agents can query the same data through ClickHouse's MCP server. MCP (Model Context Protocol) is a protocol for connecting AI agents to tools, and ClickHouse's MCP server is the route the listing names for outside agents. His technicians' assistant counts as one of those other AI agents, so ClickHouse's MCP server is how it would query the meter readings.